**"The path to an AI-native SDLC" on decades-old codebases**

"The path to an AI-native SDLC," published by Anthropic on December 17, 2026, addresses where a team with a decades-old codebase should begin. Its authors write, "This is the hardest case we see." They tell teams not to start on their most fragile system. A small task is the recommended starting point, with test coverage, on-call triage or one migration given as examples. For the larger job, they point to Anthropic's guide to preparing for AI-driven code modernization.